**My history viewer shows file names and sizes for each revision. What will it have to work with once a version is redacted?**

It loses both of those. Redacting a memory version in a Claude Managed Agents memory store (public beta) scrubs a historical snapshot by clearing four fields: `content`, `content_sha256`, `content_size_bytes` and `path`. Your viewer therefore can't display the file name or size for that entry. All remaining fields stay, including the actor in `created_by` and the timestamps, so the audit trail still shows who made the change and when. After redaction, the version also records `redacted_at` and `redacted_by`, which let the viewer mark the entry as redacted. The Python SDK call is `client.beta.memory_stores.memory_versions.redact(version_id, memory_store_id=store.id)`.